**What happens before the first word appears**

Tomás, a student learning the Claude API, pastes in a long history chapter and asks for a summary. He had assumed Claude starts writing the moment a message arrives, and he wants to know what goes on first.

Claude does a large amount of preprocessing on the input before it responds. The order is:

1. It tokenizes the prompt, meaning it splits it into smaller pieces called tokens.
2. It creates embeddings for each token.
3. It adds context based on the surrounding text.
4. Only then does it generate the output text.

The first three steps work on the input message alone, and the fourth produces the summary. If Tomás plans to send the same chapter repeatedly, the Claude API's prompt caching feature can save those first three steps for reuse.